Every `thinking` block logged by a beekeeping advisor, written in C# against the Messages API, contains a signature and nothing readable. The developer suspects a deserialization bug, but this is the default on Claude Sonnet 5.6: a `thinking` block arrives with a signature and no text. That default hides the model's reasoning, and it also hides the progress updates that the model writes between tool calls.

Text appears once the request sets `display` in the thinking configuration. The property is `Display` in C# and Go, and `display_` in Ruby. Two values bring text back. `"summarized"` returns summaries of the reasoning along with the progress updates. `"updates"` returns only a summary of each progress update and needs the `thinking-display-updates-2026-08-18` beta header.

```json
{
  "thinking": { "type": "adaptive", "display": "summarized" }
}
```